**`session.status_idle` and `session.status_idled` carry no guarantee under async tools**

`session.status_idle` (a stream event) and `session.status_idled` (a webhook) both report that a Claude Managed Agents session has gone idle. Neither is a dependable notice of a pending tool call once the session was created with async tools, the setting that lets the agent work on while calls run. Such a session keeps its `running` status for as long as anything besides the waiting call can continue. A call that needs the client's result or approval may therefore sit open without either signal ever being sent.